With a pull request already open, your latest uncommitted edits can stay off it when you run `/ship` in Claude Code. A public repository can cause this, and so can auto-merge being on, or a cherry-pick or merge that's in progress. Check whether the reply contains a `git push` line. When it does, you make the commit and then run the line. When it doesn't, the reply says when to repeat `/ship`. The message for this case is `/ship didn't commit your uncommitted work`.